**We're spread across clouds: some AWS, some Google Cloud, a bit of Microsoft. Will Agent Skills work on all of them, or are there gotchas?**

Agent Skills are stable on four platforms: the Claude API, Claude Platform on AWS, Claude Models on Google Cloud (Anthropic managed), and Microsoft Foundry. Foundry comes with two conditions. Skills work there only on deployments hosted on Anthropic, so check how your Foundry deployment is hosted first. Foundry also doesn't support the skill version download endpoint:

```
GET /v1/skills/{skill_id}/versions/{version}/content
```

Any tooling of yours that downloads a Skill version's content through that endpoint can't rely on it on Foundry.